The value `dreaming-2026-04-21` appears in every example request that Anthropic gives for archiving a dream, the asynchronous memory-reorganizing job of the Claude API's Dreams API (research preview). It travels in the `anthropic-beta` header, typed as an array of AnthropicBeta values. Those examples also carry `2026-10-21` in the string header `anthropic-version`. A third string header, `anthropic-workspace-id`, is accepted as well. All three are optional headers of the Archive a Dream endpoint, `POST /v1/dreams/{dream_id}/archive`.